On-demand compaction, in beta on the Claude API, has two preconditions that can be verified before anything is sent. The first is model support: call the Models API with the `compact-2026-09-04` beta header and read the model's `capabilities.compaction` field (`Capabilities.Compaction` in C# and Go). The second is size. The conversation being summarized must still fit within the model's context window, which means the application has to compact while the history is below that limit.